**Reconstructing last month's group changes**

Several engineers at a manufacturing firm ended up in the wrong groups after a reorganization, and Oleg, the Primary Owner of the firm's Claude Desktop deployment, wants to see the sequence of changes instead of asking each administrator from memory.

The audit log export in the Enterprise Admin Console gives him a zipped CSV file of events such as invitations, role changes, and group changes. An Owner or Primary Owner produces it this way:

1. Go to **Organization settings > Desktop 3P > Telemetry & updates**.
2. Click **Export logs** under **Compliance**.
3. Choose dates within the past 180 days.
4. Click **Export**.

An email then arrives with a download link that expires after 24 hours. The file omits some administrator changes, such as new API keys and saves of the Claude Desktop configuration and permission policies.